# Decision Guide: Form Mode or URL Mode for MCP Elicitation

Elicitation is one of the features that a Model Context Protocol (MCP) client can provide to a server, in addition to using the context the server supplies. Through it, a server asks the user for information. In protocol version 2026-07-28 there are two modes, and a server author picks between them with two questions.

## Question 1: Should the data travel through the client?

**Choose form mode** when the server needs structured data that the client can collect. The request includes a schema, and the client uses that schema both to build an input form and to validate what the user enters. A seat preference or a booking confirmation fits this mode.

**Choose URL mode** for sensitive flows such as credential entry or third-party OAuth authorization. The server supplies a URL for the user to open. The interaction takes place out of band, and its data never passes through the client.

## Question 2: Did the client declare that mode?

Every request states which modes the client supports, in its `elicitation` capability. A server must not use a mode that the client left undeclared.

| `elicitation` value | Modes the server may use |
|---|---|
| `{}` | Form mode only |
| `{ "form": {}, "url": {} }` | Form mode and URL mode |

The empty object does not mean "everything" and does not mean "nothing". It declares form mode alone. A server that wants to send the user to an OAuth page cannot use URL mode for a request whose capability is `{}`, while it can for a request that carries `{ "form": {}, "url": {} }`.